Many open-source maintainers have begun to ignore anything that looks AI-generated, Anthropic says, amid the large volumes of low-quality automated reports already reaching them. A reporter who adds to that volume without adding signal makes matters worse for all parties, the reporter among them. Whether an upstream finding gets acted on therefore depends on how good the report is. Anthropic makes this point in "Preparing your security program for AI-accelerated offense," under the heading "Advice for submitting vulnerability reports to others."